An incident responder needs every failed login on one system from the last day and would rather ask than write the query herself. Anthropic's security analysts can do this with CLUE Investigate, part of the company's CLUE detection and response platform, which lets them query all security-critical logs in natural language. An analyst asks, "What are all the failed logins for this system over the past day?" and Claude executes the necessary SQL queries. Jackie Bow, technical lead of the team behind CLUE, says, "Claude is much better at writing precise queries than humans are." Underneath, the tool runs an agentic loop: an orchestrator issues commands to sub-agents, which execute queries in parallel, gather findings and synthesize the results into coherent investigation summaries.